**Checking my understanding: in `commerce_common`, the Agent SDK helpers and the MCP server helpers are separate modules with separate dependencies?**

That's correct. In the `commerce_common` package of Anthropic's anthropics/commerce-agents repository, `agent_sdk.py` holds the plumbing shared by the SDK runtimes plus its `round_closes_turn` hook, and it needs `claude-agent-sdk`. The other module, `mcp_server.py`, holds the plumbing shared by the MCP servers and needs `mcp`. That plumbing consists of `registrar` and the loopback bind guard. `registrar` leaves two things out: tools that are switched off and the `status` argument.